# Glossary: five terms for long Claude Fable 5 sessions

**Early stopping.** A rare behavior of Claude Fable 5 deep into a long session. The model announces a step ("I'll now run X") and closes the turn without making the tool call, or it requests permission although it already has what it needs. Replying "continue" or "go ahead and do it end to end" gets it moving again. A checkpoint instruction, meaning a prompt that says when a pause is warranted, defines the legitimate stops.

**Last-paragraph check.** A rule in the system reminder of an autonomous pipeline. Before finishing, Claude Fable 5 inspects its closing paragraph. A plan, an analysis, a question, a list of next steps, or a promise about undone work ("I'll…", "let me know when…") means the work gets done now, with tool calls. The turn closes only on completion or when input that only the user can give is missing.

**Context-budget concern.** The occasional tendency of Claude Fable 5, in very long sessions, to propose a fresh session, offer a summary and handoff, or cut its work short. The most frequent trigger is a remaining-token countdown shown to the model. Hide such counts where possible; otherwise tell the model it has ample context and should carry on.

**Bootstrapping memory.** Filling a note store from existing history by asking Claude Fable 5 to reflect on previous sessions, use subagents to identify core themes and lessons, save them in a named location, and reference that location in the future.

**Send-to-user tool.** A tool the developer defines for long, asynchronous agents. It puts a message in front of the user word for word while the agent's turn stays open. The text survives unchanged because tool inputs are never summarized.